Five top-level categories make up a suggested layout for a customer support knowledge base: Getting Started, Features & How-tos, Integrations, Troubleshooting, and Billing & Account. The aim behind the layout is for the hierarchy to follow the way customers think. This structure comes from Anthropic's knowledge-work-plugins repository on GitHub, where the customer-support plugin's /kb-article skill gives it to Claude as guidance for organizing the help articles it writes.